A new hire on a fintech infrastructure team notices that one rule sets no intended recipient for incoming tokens and asks whether tokens addressed to anyone will get through.

They will not. In the `anthropic_federation_rules` data source of the Anthropic Terraform provider (public beta), a federation rule's `match.audience` is an exact match against the JWT's `aud` (audience) claim. If `aud` is an array, any element can match. When `audience` is omitted, the check remains: the JWT's `aud` must still equal Anthropic's expected audience for the issuer. Setting the field overrides that default with the value given. An empty field thus means the default audience is required.

```hcl
data "anthropic_federation_rules" "all" {}

output "audiences" {
  value = { for r in data.anthropic_federation_rules.all.items :
    r.id => r.match.audience }
}
```